**Draining** is the status of a customer-owned Amazon S3 bucket in Enterprise Frontier Safeguards (EFS, in beta) that no workspace uses now but one did before. While it shows, keep the bucket, its versioning, its lifecycle rules, its KMS key, and its IAM roles in place. The status doesn't end by itself. It ends when you delete the storage destination or select the bucket for a workspace again.